**How do I know which public key verifies a Claude sign-in ID token? The key set has several.**

Read the token's header. An ID token from signing in with Claude (beta) names the key that signed it through two header values: `kid`, the key ID, and `alg`, the algorithm. Every key in the published set carries the same two properties, so select the one that matches.

The set lives at the `jwks_uri` in the discovery document, `https://identity.anthropic.com/users/jwks.json`. It mixes two key types: P-256 elliptic curve keys, used for ES256 signatures, and RSA keys, used for RS256. Fetch keys from that URL instead of hardcoding them. Matching a key isn't a reason to allow either algorithm: except during a switch, accept only the one your app is set to.